**Q: Some `tool_name` values in my `anthropic_beta_rbac_role_permissions` output end in a long hex string. I assume I can decode that back to the real tool name?**

You can't. In this data source of the Anthropic Terraform provider (`anthropics/anthropic`, public beta), `connector_tool.tool_name` is the published name of the connector tool that the permission applies to. When the published name contains characters outside `[a-zA-Z0-9_-]`, or collides with a reserved form, it is server-encoded into the form `{prefix}_{32-hex}`.

That encoded value consists of a shortened readable prefix of the name plus a hash. The form is stable, but the published name is not recoverable from it. The prefix shows only a shortened part of the name.